**Are the Admin API tunnel endpoints still the right ones?**

*Our scripts have managed tunnels through `/v1/organizations/tunnels` for a while. A colleague says there's something newer. Did the old endpoints get shut off?*

They still work for now. The Claude API's Tunnels API, whose endpoints live under `/v1/tunnels`, supersedes the Admin API endpoints at `/v1/organizations/tunnels`. Those older endpoints remain available during a migration window, which gives you time to move your scripts over.

In the newer API, for example, rotating a tunnel's connector token is `POST /v1/tunnels/{tunnel_id}/rotate_token`. Plan the move with two conditions in mind: the Tunnels API is in research preview and may change without a deprecation period, and its requests require the `anthropic-beta: mcp-tunnels-2026-06-22` header.